**Two winners, plus anything level with them**

A sweep over Claude models, effort levels and thinking settings can end with two leaders: the best setup inside the per-task cost limit and, if different, the best costing no more than today's. Setups tied with either one advance as well. They are picked from the full eval, which is withheld from any setup measured over the limit by more than the noise; those are labeled as above the cost limit. In a measured latency search on the Claude API, the advancing group is the configurations carried forward.